A trial record should be made at the time of the event, be the first recording of the information, be accurate, complete and legible, carry the signature and date of whoever performed or recorded the procedure, and include the subject ID so that it traces to the participant. Those requirements apply to items such as ECG printouts, progress notes, medical records, device interrogation reports, study-specific worksheets, and lab and imaging reports. Anthropic's clinical-trial-protocol skill (anthropics/healthcare on GitHub) calls these original records of clinical findings, observations or activities source documents.